To give an interface atmosphere and depth where a plain solid color would be the default, Claude is told to apply gradient meshes, noise textures, geometric patterns, layered transparencies, dramatic shadows, decorative borders, custom cursors and grain overlays. To keep the layout unexpected, it is told to use asymmetry, overlap, diagonal flow and grid-breaking elements, along with generous negative space or controlled density. These directions on backgrounds and spatial composition are part of frontend-design, a skill (a SKILL.md file of custom instructions) that Anthropic showed as an example on November 19, 2025.